**A vendor's download page offers arm64 and amd64 Linux builds. Which one should my Managed Agents agent fetch?**

Take the amd64 build, provided the agent runs in a `cloud` environment. Cloud sandboxes in Claude Managed Agents (beta) use the x86_64 architecture, which is also called amd64. Should the vendor also ask for a distribution, the operating system is Ubuntu 24.04 LTS.

| Property | `cloud` sandbox |
| --- | --- |
| Architecture | x86_64 (amd64) |
| Operating system | Ubuntu 24.04 LTS |

Both values describe `cloud` environments only, where the sandbox is an isolated Linux container on Anthropic-managed infrastructure. A self-hosted sandbox runs on your infrastructure with whatever your worker provides, so for that case check your own machines before choosing a build.